Defense Access participants in Anthropic's Cyber Verification Program (CVP) who use Claude Console must meet the updated security requirements by February 28, 2027. Anthropic is giving advance notice of this date. If the requirements aren't met by then, the participant's CVP access will turn off, and it stays off until they are met.